**Five mistaken beliefs about multiagent teams in Claude Managed Agents**

In a multiagent session of Claude Managed Agents (beta), a lead agent delegates to agents on its roster, and each runs in its own thread. The corrections below use an engineering team built with the Python SDK: a lead, a concurrency reviewer and a test writer.

*"Three reviews need three reviewer agents."* One rostered agent can be spawned many times. The lead sends identical changed paths and invariants to three threads of the same reviewer, runs a test-writer task alongside them, and afterwards merges the findings and removes duplicates.

*"A subagent knows which files the lead just edited."* The threads share a container filesystem, but no thread sees another's conversation. Every delegated task has to spell out its input and output paths.

*"A reported bug is ready to fix."* The lead first checks each finding against the code. Only then does it fix the problem and have the test writer run the tests again. Design decisions and the final summary stay with the lead.

*"The lead is created first, as the head of the team."* Its roster needs IDs that `client.beta.agents.create` returns for the specialists, so it comes last. Those IDs sit next to an object for the lead itself inside the `multiagent_20261001` config:

```python
"subagents": {"type": "enabled",
              "predefined_agents": [reviewer.id, test_writer.id, {"type": "self"}],
              "inline_agents": {"type": "disabled"}}
```

*"Only specialists need a useful `description`."* The coordinator picks whom to spawn from each roster entry's name and description, and `{"type": "self"}` is one of those entries. The lead's text can therefore explain what a copy is for: "A copy can be spawned to own one independent change." A specialist's text covers what it does, what to hand it and what it reports.